Checking or changing settings and reviewing past activity are handled by four tools in the Desktop Commander extension for Claude. Configuration is read with `get_config` and changed with `set_config_value`, while `get_usage_stats` and `get_recent_tool_calls` report usage statistics and the most recent tool calls. These four sit in the same tool list as the extension's file, search and process tools on its Claude marketplace listing.